The MindMeister MCP server, which connects a MindMeister mind map workspace to an AI assistant, provides three tools related to sharing:

```
mm_share_links_create
mm_share_links_delete
mm_collaborators_list
```

The first two create and delete share links, and the third lists collaborators. These names appear in the tool list of the MindMeister plugin in the Claude marketplace.